On the train home, Amara follows a Claude Code session from her phone through Remote Control. The replies are long for a small screen, and she assumes she has to wait until she's back at her terminal to change that.

She doesn't have to wait. The `/output-style` command switches the output style, the instructions that set Claude's tone and response format for a session, and it works from the mobile app or web via Remote Control. It also works in non-interactive mode and in Agent SDK sessions. This requires Claude Code v2.1.269 or later.

```text
/output-style concise
```

One limit applies on her phone: via Remote Control she can list and select only built-in styles. Those are Default, Proactive, Concise, Explanatory, and Learning, so a custom style that her team wrote can't be chosen there.